All the writing of a protocol in the clinical-trial-protocol skill (anthropics/healthcare repository on GitHub) happens in three steps: Step 2 produces Sections 1-6, Step 3 produces Sections 7-8, and Step 4 produces Sections 9-12. What remains afterward is to put those finished pieces into one document without adding new text. That job belongs to Step 5, titled "Concatenate Final Protocol," whose notes call it "a simple concatenation step - no content generation occurs."